**Q: Quick check: the session budget on an Anthropic Managed Agents deployment is dollars only for now, at least as Terraform reports it?**

A: Yes. In the `anthropic_beta_deployment` data source of the Anthropic Terraform provider, `budget.limit.max_list_cost.currency` is an uppercase ISO-4217 currency code, and `USD` is the only currency currently supported. The accepted set is closed and grows only when a new currency is priced. The code sits beside `amount` within `max_list_cost`, the maximum list cost a session created from the Claude Managed Agents deployment may accrue. With `USD`, that `amount` string is in cents, so "2500" is $25.00.